**Post-Incident Review: A 403 During a Claude Opus 5.6 Demo Rehearsal**

*Summary.* An engineer rehearsing a demo on a laptop received a 403 error from Claude Models on Google Cloud (Google managed), the Claude offering that Google runs in Agent Platform. The requests targeted Claude Opus 5.6.

*Checks that passed*

1. **Tooling.** Local development needs the gcloud CLI, Google Cloud's command-line tool, and it was installed.
2. **Project.** The Google Cloud project was able to use Agent Platform, which is a prerequisite for any call.
3. **IAM role.** The calling identity must hold a role that includes the `aiplatform.endpoints.predict` permission. The engineer had Agent Platform User (`roles/aiplatform.user`), which is one such role.
4. **Credentials.** The demo used both the Anthropic SDK and cURL, and each has its own path. The SDK client relies on Application Default Credentials, which may have to be set up with `gcloud auth application-default login`. The cURL script took its token from `gcloud auth print-access-token`. That command draws on the gcloud CLI's own login, so `gcloud auth login` or `gcloud init` has to come first. The engineer had completed both paths.

*Cause.* Claude Opus 5.6 has an additional project-level requirement on this offering. The project must either have data sharing turned on or have zero data retention approved for that model. This project had neither, and in that state requests for the model return 403.

*Resolution.* The project owner turned on data sharing, and the rehearsal continued.

*Follow-up.* The team's setup guide now lists the Claude Opus 5.6 condition as a separate item beside the project, role, CLI and credential requirements.